**Q: Does SEP-2567 tell me how long my client can cache `tools/list`?**

No, that part belongs to SEP-2549. The two Model Context Protocol proposals are complementary. SEP-2567 (created 2026-03-11) removes the session as a source of variation in list results, so there is a stable thing to cache. SEP-2549 covers how a client learns that a cached list has gone stale: it defines a server-advertised TTL (time to live) on list responses and the interaction with `notifications/*/list_changed`. Lists can still change for reasons such as a new server deployment or a change in a user's granted scopes, so look to SEP-2549 for how long to cache and when to invalidate.